A parent who teaches two children at home wants a resource on volcanoes for tomorrow. He expects to change some wording, include an activity and end up with paper copies, so he wonders whether a generated resource can be altered afterward. The Claude marketplace listing for the Diffit plugin describes a workflow that covers these steps. First, he asks Claude for what he needs, and Diffit generates the resource while he watches. Next, he opens the result in Diffit, where the listing says he can "edit, add activities, and print or export to your favorite tool." The work is therefore split between two places: the request is made to Claude, and the editing, added activities, printing and exporting follow from opening the resource in Diffit. For paper copies he prints, and for use in another program he exports.